**Q: I set the project and workspace for `AnthropicGoogleCloud` through environment variables, so there must be one for the location too. What's it called?**

There isn't one. In the Anthropic Python SDK, the `AnthropicGoogleCloud` client for Claude Models on Google Cloud (Anthropic managed) can read `project` from `ANTHROPIC_GOOGLE_CLOUD_PROJECT` and `workspace_id` from `ANTHROPIC_GOOGLE_CLOUD_WORKSPACE_ID`, but `location` has no environment variable. Pass it to the constructor:

```python
from anthropic import AnthropicGoogleCloud

# project and workspace_id come from the environment here
client = AnthropicGoogleCloud(location="us-central1")
```

The `location` argument is required only when the client derives the base URL itself. If you override the derived URL with the `base_url` argument or the `ANTHROPIC_GOOGLE_CLOUD_BASE_URL` variable, you can leave `location` out.